**Operations note: changing Anthropic Java SDK tracing at deploy time**

Operators can adjust OpenTelemetry tracing in a Java service that calls the Claude API through environment variables or JVM system properties. How the developers built the client matters to the result, so this note lists what to look for in the code.

*Environment variables.* These reach a client only if it was built with `fromEnv()`, either as `AnthropicOkHttpClient.fromEnv()` or as `AnthropicOkHttpClient.builder().fromEnv()`. If an edit to a tracing variable has no effect, look for that call first, since a client without it ignores the variables.

*System properties.* The SDK has three:

- `anthropic.openTelemetry`
- `anthropic.openTelemetryTracesContentMode`
- `anthropic.openTelemetryTracesMaxContentBytes`

Each takes precedence over the environment. A property left on the JVM is therefore the second suspect when a changed variable appears to do nothing.

*Options written in code.* Developers who customize tracing keep what `fromEnv()` read by beginning with `OpenTelemetryOptions.fromEnv()`:

```java
var envOptions = OpenTelemetryOptions.fromEnv();
```

From that value, `envOptions.toBuilder()` opens the top-level options for changes, and `envOptions.traces().toBuilder()` opens the nested trace options.

*Clients with tracing off.* OpenTelemetry is disabled client by client, which lets a service hold a traced client and an untraced one at once:

```java
var quietClient = AnthropicOkHttpClient.builder().fromEnv().openTelemetry(false).build();
```

When some Claude API calls show spans and others do not, find out whether the silent calls go through a client built with `openTelemetry(false)`.